# Three teams, three egress modes: case studies in self-hosted Claude Managed Agents

Each team below runs self-hosted Claude Managed Agents on Kubernetes, where an agent's shell and file tools execute in a sandbox pod. The value `egress.mode` in `cma-values.yaml` decides what that pod can reach. All three teams picked the narrowest mode in which their commands work, because a prompt injection can make an agent send data to any address that its sandbox can reach.

**Offline scripts: `closed`.** The first team's agents run commands that need no network. They kept the default, `closed`, which allows only their servers and the dispatcher, with no DNS server. An agent that tries `pip install`, or `curl` to a website, sees the command fail in this mode.

**One Git host: `gateway`.** The second team's agents need a single Git host. In `gateway` mode, sandboxes reach the servers, the dispatcher and, through the egress gateway, the listed hosts. The team listed only that host, aware that sandbox code can send data to any listed host that accepts uploads, this one included. They left `api.anthropic.com` off the list. The sandboxes don't need it, and code that brings its own Developer API key could send data out through it.

**Arbitrary sites: `publicInternet`.** The third team's commands need the whole internet, so they chose the mode that adds a DNS server and public access. Code in such a sandbox can send out any data that it can read, so this mode is only for agents that handle neither sensitive data nor untrusted content.

All three decided before running real sessions. After a switch to or from `closed` or `gateway`, existing sandboxes stop working, and their `/workspace` files are deleted when the sandboxes are replaced.